The `exam-forecast` skill, part of the law-student plugin in Anthropic's claude-for-legal GitHub repository, requires a fixed header on every forecast it produces. Claude is told to place it verbatim on the first line, both in chat and in the saved file:

```
STUDY NOTES — NOT LEGAL ADVICE
```

The skill forbids omitting, rephrasing or relocating this line. It also states that the header is not a disclaimer a student can ask to drop: it is the output's identity, and it keeps the forecast from being taken for a predicted exam or for legal advice.